A game studio built an agent that triages player bug reports. The studio's relay for model traffic rejects any call that asks for the answer to arrive piece by piece. As a result, not one report gets processed.

The studio runs self-hosted Claude Managed Agents, where the relay is called a model gateway and piece-by-piece delivery is called streaming. While streaming is on, a model gateway that refuses streamed calls makes every turn fail.

The first fix is to make the gateway accept streamed calls. If the studio can't do that, it turns streaming off. That means raising the read timeouts of the gateway and its proxies to match `limits.model_call_timeout` (20 minutes by default), moving to the `gateway` provider if another provider is in use, and then setting `inference.gateway.streaming` to `false` and applying the change.